A customer has told Hana, an integrations engineer at an HR software vendor, that their own sign-in system should vouch for users of her Claude connector. Her test organization has no single sign-on, so she can't reproduce that setup.

She needs to test identity provider-issued assertions for Enterprise Managed Auth (Claude Team and Enterprise plans), where the customer's identity provider signs the token that names the user. This takes a Claude organization that signs in through Okta, and such an organization can test Claude-issued assertions too. To create one:

1. Get an Okta org from the Integrator Free Plan.
2. Verify a domain and set up SSO for the Team organization.
3. Give each test user an address on that domain.
4. Sign in to Claude through SSO before testing.

Hana runs the test as an Owner or Primary Owner.